A chess academy's lesson-review agent has its MCP server address saved in several places. Before upgrading, the developer considers pasting the tunnel ID into her values file, fearing that the blank field will produce a second tunnel.

She installed MCP tunnels on Claude Platform (research preview) through the Anthropic Helm chart with programmatic access and this setting:

```yaml
tunnel:
  id: ""
  tokenVersion: "1"
```

On the first install the setup component created a tunnel and recorded its ID in the `mcp-tunnel` Secret. Whenever the component runs again, during a chart upgrade or a token rotation triggered by incrementing `tokenVersion`, it reuses that stored ID and never creates another tunnel. She can leave `id` empty. She should pass `--version` to `helm upgrade` so that a newer chart is not pulled unexpectedly.